Lucia builds dashboards for a logistics firm. After installing a Claude Code plugin for custom warnings, she writes her first rule by hand and has two plausible homes for it: the folder where the plugin is installed, or the folder of the dashboard project she is working on.

For the hookify plugin in Anthropic's claude-plugins-official repository, the answer is the project. Rule files must be created in the project's `.claude/` directory, meaning the one in the current working directory where Claude Code was started, and not in the plugin's `.claude/` directory. A file in the wrong place is the first thing the `/hookify` command file says to check when a rule doesn't trigger.

From her project root, Lucia creates the folder if it is missing:

```bash
mkdir -p .claude
```

She then saves the rule as `.claude/hookify.{name}.local.md`, for example `.claude/hookify.console-log.local.md`.